# What to Monitor When You Run Message Batches at Volume

A service built on Claude's Message Batches API submits Messages requests, which the system turns into a new Message Batch and processes asynchronously, each request independently. The service then polls the batch's status and retrieves results once processing has ended for all requests. Five measurements cover the limits along that path.

1. **Requests and bytes per batch.** A batch holds at most 100,000 Message requests or 256 MB, whichever is reached first. Track both while assembling it, because small requests reach the count first and large ones reach the size first.

2. **HTTP calls to the Batches API.** Rate limits apply to Batches API HTTP requests, so count the calls your service makes.

3. **Requests waiting to be processed.** Rate limits also apply to the number of batched requests that are waiting, which is a separate quantity from the HTTP call count.

4. **Batch age and expired requests.** Results can be accessed when all messages have completed or after 24 hours, whichever comes first. Most batches complete within 1 hour, but processing might slow down with current demand and your request volume, and more requests might then expire after 24 hours. A rising expiry count is a reason to check how much you are submitting.

5. **Spend against the Workspace limit.** The spend limit configured for your Workspace in the Claude Console might be slightly exceeded, because batches run with high throughput and concurrent processing. An alert set somewhat below the limit leaves room for that.